At month end, a controller named Sofia adds up her company's Claude costs by project tag and gets a total that differs from the bill. She wants to know which numbers she can trust for reconciliation.

For Claude organizations, three sources of spend figures should closely match the invoice: Analytics chat, the Analytics API, and spend reports exported from the analytics dashboard. Spend grouped by project tag is the exception and may not match, which explains Sofia's gap. She should reconcile against one of the three instead, for example by having an Owner click "Export spend report" in the "How much is Claude costing?" section of Analytics. If her data team pulls figures programmatically, the cost and usage endpoints of the Analytics API export include both discounted price and list price, so the team should check which price it is adding up.